A release engineer used to start a multi-step run by typing one particular word in her prompt. After an update, that word does nothing special, and she wants to know what replaced it.

Claude Code 2.1.160 renamed the dynamic-workflow trigger keyword from `workflow` to `ultracode`. The word "workflow" no longer triggers a run. She has two ways to start a dynamic workflow now. She can type `ultracode`, which Claude Code highlights in violet in the prompt input, so she can see that the trigger keyword is present. Or she can ask for a workflow in her own words, which still works. Mentioning a "workflow" in passing, for example when describing her release process, does not set off a run.